A support engineer at an online bookstore, Hana, is working on a ticket that mentions one specific revision of a skill her team manages through the Claude API. She already knows which skill and which revision are involved, and she wants to look up just that one.

For a single lookup, the Claude API offers Get Skill Version:

```
GET /v1/skills/{skill_id}/versions/{version}
```

This endpoint retrieves one version of a skill. Two path parameters identify it: `skill_id` says which skill, and `version` says which version of that skill. Hana fills in both and sends the request with the GET method. Dropping the final `{version}` segment would turn the call into List Skill Versions, `GET /v1/skills/{skill_id}/versions`. Sending DELETE to the full path would call Delete Skill Version, which deletes that version.